**Finished too fast, scored nothing**

An attempt in an eval run is marked completed, earns a 0, and yet used far less wall-clock time and far fewer requests than the task normally needs. That zero is anomalous. When hill-climbing a Claude-powered app, the criterion for identifying such attempts must be settled in advance, while there are no scores to look at, and results are then given in two versions, raw and scrubbed. The criterion is known as the scrub predicate.